**Q: I assumed Claude always knows which part of my prompt is the instruction and which part is the data. Isn't that obvious to it?**

Not reliably, if the prompt has no clear boundaries. Picture asking Claude for a decision report on 20 pages of sales records: the prompt states the request, drops the records in, and then lists five numbered analysis steps, all running together. In that layout Claude might find it hard to tell your instructions apart from the data you want analyzed, and your intent becomes harder to parse. The remedy is to mark where the data starts and stops with XML tags, for example by placing the records between `<sales_records>` and `</sales_records>` and leaving the instructions outside those tags.